**Picking a model for a coding assistant that calls the Claude API's Messages API directly. Output speed matters most. What are my options?**

Fast mode is the feature to look at. It raises output tokens per second by up to 2.5x at premium pricing, and you opt in by setting `speed: "fast"` on the request. For the Messages API on the Claude API, four models are listed:

| Model | Fast mode status |
| --- | --- |
| Claude Fable 5.2 | Available |
| Claude Mythos 5.2 | Available |
| Claude Opus 5.5 | Available |
| Claude Opus 5 | Research preview |

Claude Opus 5 has two extra requirements: access through your account manager, and the `fast-mode-2026-02-01` beta header on Messages API requests. The speed gain applies to output tokens per second, not to time to first token.